**Can I pass `--client-id` when launching the MCP Inspector's browser UI? I figured OAuth flags work in every mode.**

They don't. The MCP Inspector has five OAuth client flags, and only the CLI (`--cli`) and TUI (`--tui`) clients define them:

- `--client-config`
- `--client-id`
- `--client-secret`
- `--client-metadata-url`
- `--callback-url`

The web client obtains the same settings through its Client Settings dialog, so enter your client ID there. This split comes from how `mcp-inspector` works: it is a launcher that forwards arguments to the selected client, and each client defines its own flags, so a flag that works in one can be unknown to another. Since `--web` is the default, add `--cli` or `--tui` first when you want to use these flags.